# Side by side: the Claude API and Claude Models on Google Cloud (Anthropic managed)

The same Messages API call can go to either service. The table shows which parts of it differ.

| Part of the call | Claude API | Claude Models on Google Cloud (Anthropic managed) |
| --- | --- | --- |
| Base URL | `https://api.anthropic.com` | A project-scoped URL ending in `/invoke` |
| Credential | API key | `Authorization: Bearer` with a Google access token, and no `x-api-key` header |
| Body, response, streaming | Standard | Identical |
| `anthropic-version`, `anthropic-beta` | Standard | Identical |
| Size limit for Messages and Token Counting requests | Standard | Lower |
| Model IDs and lifecycle | Standard | Identical |

**Paths.** The familiar Claude API path is appended after `/invoke`, which puts Messages here:

```text
https://claude.googleapis.com/v1/projects/{project}/locations/global/workspaces/{workspace}/invoke/v1/messages
```

Since `{workspace}` sits in that path, an `anthropic-workspace-id` header should not be sent.

**Size.** Request size is the one exception among the otherwise unchanged parts. A very large Messages or Token Counting request that the Claude API accepts may exceed the limit on the Google Cloud offering.

**Model IDs.** The `model` value is reused as is. Claude Fable 5.2 is `claude-fable-5-2`, Claude Opus 5.6 is `claude-opus-5-6`, Claude Sonnet 5.6 is `claude-sonnet-5-6` and Claude Haiku 5.5 is `claude-haiku-5-5`. Earlier versions such as `claude-fable-5-1`, `claude-opus-4-8` and `claude-sonnet-4-6` are offered as well. Only two IDs in the list end in a date: `claude-haiku-4-5-20251001` (Claude Haiku 4.5) and `claude-opus-4-5-20251101` (Claude Opus 4.5, deprecated).

**Lifecycle.** There is one schedule to follow. The deprecation dates published for the Claude API apply to this offering.